A data analyst wants an agent to repair a small statistics script. Everything the job needs is in two files, so it has no reason to reach the internet, and he has no server of his own set aside for running the code.

Claude Managed Agents handles both points through an environment, which is a container template covering packages and networking. With the Anthropic Python SDK:

```python
from anthropic import Anthropic

client = Anthropic()
env = client.beta.environments.create(
    name="stats-fix-env",
    config={"type": "cloud", "networking": {"type": "limited"}},
)
```

Setting `type` to `cloud` runs the container in Anthropic's hosted sandbox. Setting `networking` to `{"type": "limited"}` blocks arbitrary outbound traffic, which suits a task that needs no network access. He creates the environment once and passes `env.id` as `environment_id` each time he starts a session, the single run that pairs an agent with this environment.